**MCP Inspector secrets look empty and won't save**

When the MCP Inspector's secrets file reads as empty and the Inspector declines to overwrite it, the file may have stopped decrypting. Restoring the key it was encrypted with fixes this; otherwise, delete the file and re-enter every value. The cause is a changed or lost encryption key, the one supplied through `MCP_INSPECTOR_SECRET_KEY_FILE` or `MCP_INSPECTOR_SECRET_KEY`. Supplying a key for the first time carries no such danger, because the following write converts the plaintext file where it stands.